An MCP server behind an OAuth authorization server calls for an access token, and a self-hosted Claude Managed Agents server can get one per agent on its own. It signs a JWT with a short lifetime, called a grant, and hands it to that authorization server in trade for the token. This replaces a token that you would otherwise provide. The mechanism is named workload authorization grants, abbreviated WAG, and it is a beta feature.